After one person has been enriched, a user may want other people who work at the same company. Setting `q_organization_domains_list` to that company directs the people search tool, `mcp__claude_ai_Apollo_MCP__apollo_mixed_people_api_search`, at it. The enrich-lead skill in the Apollo plugin for Claude Code and Cowork gives Claude this instruction under the next action named "Find colleagues".